After proving the idea in a Python notebook, a developer at a surf-lesson marketplace moves the code into the company's TypeScript web server. The line that creates persistent instructor notes for the booking agent was copied over with its underscore intact, and it no longer matches the client.

The call creates a Claude Managed Agents memory store (public beta), a collection of text documents that persists across sessions, and each SDK spells it in its own way:

| SDK | Create a memory store |
| --- | --- |
| Python | `client.beta.memory_stores.create(...)` |
| TypeScript | `client.beta.memoryStores.create({...})` |
| Go | `client.Beta.MemoryStores.New(ctx, ...)` |

For the web server, `memory_stores` becomes `memoryStores` and the arguments go inside an object. Should the team later add a Go worker, the verb changes too: the method is `New`, the names are capitalized, and `ctx` comes first.